When Go cannot add a module to `go.sum` inside a Claude Managed Agents (beta) sandbox with `limited` networking, the module, or one of its dependencies, may fall outside the fully served set of most modules on well-known public hosts. Versions already recorded in `go.sum` escape the problem, since Go looks up no checksum for them. Otherwise the lookup gets a 404 from `sum.golang.org`. Downloads are narrowed too: only previously cached versions of these modules come back from `proxy.golang.org`.